**I revoked an access token from a Claude sign-in and `revoked_connection_ids` came back empty. Did the revocation fail?**

Check whether that sign-in included the `offline_access` scope. If it didn't, an empty list is the expected result. In signing in with Claude, a Beta Service, a sign-in connection between the person and your app is made only when the sign-in includes `offline_access`, the scope that also gets you a refresh token.

Without `offline_access`, no connection exists to end. Sending that sign-in's access token as `token` in a revocation request ends only that one token, and `revoked_connection_ids` in the response is empty.